**`managedMcpServers` in a Claude apps gateway policy**

`managedMcpServers` provides remote MCP servers (`http` and `sse` only) to the Claude Code clients that a Claude apps gateway policy matches. It goes in that policy's `cli` block, or `code` block where the file uses that key, and needs Claude Code v2.1.259 or later on the gateway server and on clients. At boot the gateway checks each entry with the same rules Claude Code applies on the client. A failing entry makes the gateway refuse to start and name that entry.